A translation bureau's command-line tool, written in Go, shows its message batches one screenful at a time. The developer wants each group of results as a unit so that the tool can pause between groups.

The `.List()` methods in the Anthropic Go SDK fit, because each call fetches a single page as a standard response object. Items sit in `page.Data`, and the helper `.GetNextPage()` retrieves the page that follows.

```go
page, err := client.Messages.Batches.List(context.TODO(), anthropic.MessageBatchListParams{
	Limit: anthropic.Int(20),
})
for page != nil {
	for _, batch := range page.Data {
		fmt.Println(batch.ID)
	}
	page, err = page.GetNextPage()
}
if err != nil {
	panic(err.Error())
}
```

The loop runs while `page` is not `nil`, and `err` is examined afterward. A pause for the operator can go just before `GetNextPage()`. When page boundaries don't matter, `.ListAutoPaging()` iterates across all items instead.